The status dashboard for a data-migration service marks a job "nothing in flight" whenever the agent stops with its retries used up. One night the label is wrong: the job still has unfinished work open.

The shortcut fails in one case in Claude Managed Agents (beta) sessions with async tools, where the agent works through scripts. Usually an idle event carries a stop's own reason when no script is open. The exception involves an `exhausted` error (a `session.error` whose `retry_status` type is `exhausted`) from outside a model request that comes as a thread starts to run again. If it follows the client's answer to the last waiting call, or follows the server resuming work on a `running` thread, the idle event has `retries_exhausted` even though scripts are open. The dashboard therefore can't treat `retries_exhausted` alone as proof that every script has ended.